**Q: Two ideas for Claude Managed Agents: verify claims against a big pile of sources, and rename a few files in a repo. Should either one use multiple agents?**

The first one should. Cross-checking many sources is a typical job for dynamic workflows, the Claude Managed Agents feature for work that splits across agents or has many pieces. Reviewing hundreds of documents and repeating the same step across many items belong in the same group.

Renaming a few files is a simple job, so leave dynamic workflows off for that agent. Also leave them off when keeping the agent's cost down is a goal, since each agent in a workflow run consumes tokens. For the source-checking agent, that token use means its session needs a budget.